# Handoff Memo: Maintaining Our Claude Async Test Agent

You're taking over the coding agent that runs on the Claude API with async tools, on a model that supports them. Four parts of the loop look odd until you know the rules behind them.

**Why `run_tests` exists next to bash.** The suite takes 4 minutes. Anthropic-schema client tools, such as bash, text editor, memory, and computer use, can't have async calls. Slow commands therefore need a custom tool, and `run_tests` is ours.

**Why `run_tests` stays in every request.** A call is eligible for a running result followed by a late result only when its tool is a custom tool that the request defines. If a request omits the definition, the call can't be async. Keep the definition even after the call has ended, or the request returns a 400 error.

**What the wait entry says.** The wait tool lets Claude wait for a result:

```json
{ "type": "wait_20261101", "name": "wait", "max_wait_seconds": 600 }
```

Leave `type` and `name` as they are, because those values never vary. You may tune `max_wait_seconds`, an optional integer between `1` and `86400` for the longest single wait, which our code has to enforce. The only other field is the optional `cache_control`, which works as on any tool.

**Why the loop goes quiet after `wait`.** Once `run_tests` has its running result, Claude can send a `tool_use` block with `"name": "wait"` and `"input": {}`. We don't reply while the tests run. When they finish, a single `user` message carries two `tool_result` blocks: one for the `wait` call, such as "A result arrived.", and a second result for `run_tests` that holds the outcome.